The identity team at Nadia's company registers applications in Microsoft Entra with certificates and will not hand her a shared secret for the Claude apps gateway.

How the gateway authenticates to the identity provider's token endpoint is set by `token_endpoint_auth_method` in the `oidc` block of `gateway.yaml`. It accepts `client_secret_basic`, `client_secret_post`, or `private_key_jwt`. Left unset, the gateway picks one of the two `client_secret` methods from what the provider advertises, so certificate client authentication must be chosen explicitly:

```yaml
oidc:
  token_endpoint_auth_method: private_key_jwt
```

With that value, Nadia must also add a `client_assertion` block under `oidc` containing `private_key_pem` and `certificate_pem`, the private key and its certificate, and she leaves `client_secret` out. This requires Claude Code v2.1.284 or later on the gateway server.